On a ferry operator's staff dashboard, the daily crossing report is uploaded for Claude, and dispatchers want a timestamp showing how long they can keep asking about it. The developer considered computing the time by hand in PHP.

The Files API returns it. With the Anthropic PHP SDK (0.43.0 or later, no beta header), upload the report with `expiresInSeconds` and read `expiresAt` from the returned object:

```php
use Anthropic\Core\FileParam;

$temporary = $client->files->upload(
    file: FileParam::fromString($content, 'report.txt', contentType: 'text/plain'),
    expiresInSeconds: 86400,
);
echo $temporary->expiresAt?->format(DATE_ATOM), "\n";
```

Here 86,400 seconds is one day from the upload, within the allowed range of 3,600 to 7,776,000. The `?->` is PHP's nullsafe operator. It matters because `expiresAt` is `null` for a file with no expiry, and the operator skips the `format()` call in that case. The expiry is fixed once set and doesn't guarantee deletion.